# Troubleshooting an Agent Skill that is erratic, slow or stuck in evals

These entries assume that you run test cases against an Agent Skill, aggregate the grades into a benchmark, and keep each run's execution transcript, the full log of the model's actions during that run.

**The same eval passes on one run and fails on the next.**
With multiple runs per eval, this shows up as high `stddev` in the benchmark. There are two likely causes. The eval may be flaky, meaning sensitive to model randomness, or the skill's wording may leave enough room that the model reads it differently each time. Reduce the ambiguity with examples or more specific guidance.

**One eval takes 3x longer than the others.**
A time or token outlier calls for reading that eval's transcript to locate the bottleneck. If the agent spent its time on unproductive steps, the instructions behind those steps may need simplifying or removing. Unnecessary validation and unneeded intermediate outputs are examples of such wasted work.

**The agent ignored an instruction.**
The instruction may be ambiguous, so clarify it. Look at its style too. A rigid directive of the form "ALWAYS do X, NEVER do Y" works less well than a reasoned one such as "Do X because Y tends to cause Z", since models follow instructions more reliably when they understand the purpose.

**Pass rates have stopped rising although rules keep being added.**
The skill may be over-constrained. A smaller set of better instructions often outperforms an exhaustive rule list. Try taking instructions out, rerun the evals, and see whether the results hold or improve.